**Our crawler tool runs asynchronously and prefixes its output with "Job 31:". A colleague says that prefix marks the text as ours, so we can relax our handling. Is he right?**

He isn't. With async tools on the Messages API, a late result is the `tool_result` block that you send after first answering a call with `status: "running"`. That block is tool output, and it has to be handled as untrusted, like the output of any tool. Repeating the job ID can help Claude tell which call the output belongs to when several calls run at once, but it says nothing about whether the text after it is safe. Whatever the crawler fetched is still outside content, so apply your handling for untrusted tool output to every late result, prefix or not.